Something puzzles the developer of a chemistry lab-prep assistant. She switched her Claude API requests to streaming, yet with thinking enabled, hard questions about dilution steps still leave the chat window empty for several seconds before words appear. She suspects a proxy is buffering the response.

The silence can come from the model itself. When a Claude model thinks before it answers, a streamed response can open with seconds in which nothing visible arrives. What streams during that thinking phase is governed by the `display` field on the thinking configuration. It can be set to stream nothing readable, a readable summary, or, on some models, short progress notes written between tool calls. Values and defaults vary by model, so she should check them for the model she runs, then time how soon users first see anything, along with time to first text and time to finish.